Who wrote a paper, which journal carried it, what year it appeared and how many citations it has are details a reader often checks in a study. In Claude, these can be reviewed through the Consensus connector, along with the paper's abstract and DOI, when available. Reviewing paper details is one of the uses given in the Claude marketplace listing for Consensus.